**How to set up a repository and start your first task in Claude Code**

These steps use Claude Code commands, which you type inside a session. If you forget a name, enter `/` to list what is available, then keep typing letters to filter. A small number of commands only show up in that menu once you have typed the whole name.

**Set up the project**

1. Check whether the repository has an `AGENTS.md`. If it does, skip steps 2 and 3.
2. Run `/init`. Claude Code generates a starter `CLAUDE.md`.
3. Run `/memory` to refine that file.
4. Run `/mcp` to set up any MCP servers the project needs.
5. Ask Claude to create any subagents you want. Subagents are what Claude hands side tasks to.
6. Run `/permissions` to set your approval rules.

**Begin the work**

7. Before a large change, run `/plan` so that Claude writes a plan first.
8. Run `/model` if you want a different model, and `/effort` to adjust how much reasoning the model applies.

**Keep the conversation manageable**

9. Once the conversation has grown long, run `/context` to see what is taking up the context window.
10. Run `/compact` to summarize the conversation and free space.
11. For a side question that should stay out of the conversation history, use `/btw`.

A first session in a repository without an `AGENTS.md` might therefore open with these commands, each sent as its own message:

```
/init
/memory
/mcp
/permissions
/plan
```